The Monitor tool watches a command's output in a Code session, and each new batch of that output starts a turn with nobody typing. Claude Desktop v4.16336.0 (2026-11-03) added it to Code sessions in third-party (3P) deployments, where Bash is available. To turn it off, put `Monitor` in the `disabledBuiltinTools` setting.